Effort works as a dial for the number of tokens Claude spends on a response. Turning it down gives up depth in return for speed and lower cost, all on the same model. It also changes how readily and how deeply Claude thinks, meaning how much it reasons before answering. A developer raises effort when answers are shallow and lowers it when routine requests cost too much or take too long. In Managed Agents, effort is set on the agent's model.